**Checking token expiry with a backdated JWT**

Expiry can be tested without waiting by signing a token whose `exp` claim is already an hour old. Anthropic's guide "Scaling agentic coding across your organization" does so in `test_verify_expired_token`, shown below. A companion test confirms a fresh access token's `user_id`, `type` and `exp` claims through `jwt.decode(token, "test_secret", algorithms=["HS256"])`.

```python
payload = {
    'user_id': 1,
    'type': 'access',
    'exp': datetime.utcnow() - timedelta(hours=1)
}
expired_token = jwt.encode(payload, "test_secret", algorithm="HS256")
result = auth_system.verify_token(expired_token)
assert result['valid'] == False
assert result['error'] == 'Token expired'
```